An IT technician at an architecture firm has been asked to put Claude on every staff computer. The drafting team works on Windows PCs and the designers use Macs, and she wants to know whether one app can cover both groups.

Claude Desktop fits, because it can be deployed on Windows and on macOS. The Claude Help Center gives each platform its own deployment guide. She follows "Deploy Claude Desktop for Windows" for the drafting team's PCs and "Deploy Claude Desktop for macOS" for the designers' Macs. Both guides are in the Claude Desktop collection, under the General heading. That heading also holds a separate article, "Install Claude Desktop", which covers installation.